An agency assessor is verifying a vendor's claim in the federal catalog of authorized cloud services. She has been told that Anthropic's government product holds the High level, yet she expected to find it under the company's own name and is unsure where to look.

Claude for Government's FedRAMP High authorization is listed on the FedRAMP Marketplace under Palantir Federal Cloud Service – Supporting Services. Anthropic gives the reason: Claude for Government runs on Palantir's FedStart platform. The product works in the Claude Desktop app, connected to a dedicated government environment inside Palantir's FedRAMP High boundary. She should look up the Palantir listing by that exact name. If she needs the documentation package, Anthropic directs requests straight to FedRAMP through the FedRAMP Package Access Request Form.